**I wrote a Claude Code plugin with its own compaction hook, and on my work machine it never fires. What's going on?**

If the sec-default mod is seated there, that is expected. Claude Code's sec-default continues `session.compact` past the user tier whole, and the user tier is where the plugins you install run, so a person's own compaction hook does not run. A conversation that a person's plugin answers in place of a compaction is never installed; what a compaction leaves is the engine's or the organization's own making, with its summary stored as made. Your plugin may still ask for a compaction, which the engine then makes.